**The Morning Plant Pulse in Claude for Manufacturing**

Claude for Manufacturing, a reference plugin in Anthropic's `anthropics/claude-plugins-official` repository, includes a skill named `morning-plant-pulse`. It runs what the plugin calls Chain 3, a sequence of two other skills followed by a publishing step: `data-consolidate` → `daily-production-report` → publish. The chain runs overnight so that the production report already exists when the morning meeting begins. By the skill's own account, a supervisor otherwise spends sixty to ninety minutes building that page by hand from the same four or five exports.

The raw material is last night's planning, production and maintenance exports, which are CSV or XLSX files in the M365 export folder. No connector is required, and the folder alone is enough to run on. Where the plant's ERP (NetSuite or Infor M3) is connected, the skill reads standard cost and open work orders from it. Maintenance work orders in progress come from a connector to the CMMS (the computerized maintenance management system), or from the maintenance export when there is none.

After joining the exports and flagging mismatched keys by class, the chain computes output against plan and OEE (overall equipment effectiveness), with the three components of OEE shown separately. Downtime is ranked twice, once by minutes and once by frequency. Losses are priced in dollars, and the exceptions that need a decision today are listed.

This chain is the only scheduled one in the plugin and the only one without an approval gate. The skill treats these as a single fact: it reads, it produces a page, and it writes to no system of record. Its dashboard lives in the user's own Claude artifact store, which is not a system of record either. The skill gives this as the reason it is safe to run unattended, and as the reason no other chain in the build should ever be scheduled.